After each weekly planning call, a product launch manager finds that nobody wrote down who agreed to do what, and the follow-ups slip. He wants the meeting itself to produce the list. monday, the AI workspace sold through the Claude Marketplace and powered by Claude, has a feature called AI Notetaker for this purpose. It turns meetings into two outputs: notes and action items. The listing puts it under the heading "Turn meetings into action" and says the results are ones "your team and agents can act on." The action items from his call could therefore be picked up by a colleague or by one of monday's agents.